Each theme in Anthropic's Theme examples plugin for Claude Code desktop is made for either a light or a dark window. Eight of the twenty come in both kinds, and each of those names its twin. Whether the window follows a theme's kind is up to the app and depends on its version. Where the window keeps the user's own setting, the user picks a theme made for that setting or changes it under Settings, General, Appearance.